**How is Claude Ship billed? A colleague told me Claude Approvals is completely free.**

Your colleague is only partly right. Anthropic's Claude Ship is usage-based, and its Claude Approvals agent has no base charge, but two things can still be billed. Classifiers in an approval policy are charged on the tokens they use. A policy that uses Claude's review triggers a billed Code Review, even in observe mode, where Claude Approvals posts decisions without approving. For the other two agents, Code Review and PR Steward, admins can set spend limits. To size the cost, Anthropic suggests piloting on a few repos with caps set first.